**Retries, imports and MCP servers in Claude Code Action's code**

A call to the GitHub API from Claude Code Action's code should go through retry logic, which contributors find in `src/utils/retry.ts`. Import statements can leave off the `.js` extension because of the setting `moduleResolution: "bundler"`. At runtime, MCP servers get auto-installed under `~/.claude/mcp/github-{type}-server/`. All three points appear among the code conventions in the CLAUDE.md of anthropics/claude-code-action.